A hospital supply analyst has forty pages describing the tables in her inventory database. Claude needs them for some questions and not for others, and pasting them into the main instructions would bury everything else.

A skill's `references/` directory is meant for this kind of material, according to the skill-creator guide in the plugin-dev plugin (anthropics/claude-plugins-official). A skill is a package built around a required `SKILL.md` instruction file, and `references/` is an optional folder of documentation loaded into context as needed to inform Claude's process and thinking. The guide's use cases are database schemas, API documentation, domain knowledge, company policies and detailed workflow guides. Its examples include `references/finance.md` for financial schemas and `references/api_docs.md` for API specifications.

These files are loaded only when Claude determines they are needed, which keeps `SKILL.md` lean.